Field technicians request long repair manuals through a mobile backend whose connections can't stay open for an hour. The developer has been cutting requests off with a client-side timer.

Resumable Messages (beta header `resumption-2026-10-08`; on the Claude API, Claude Opus 4.8 and Claude 5 and later models) offer a setting for this: the server timeout. When a response stops at the server timeout, the API can pause the turn and return a resumption token. If a request can't run for 60 minutes, shorten the server timeout so that the turn pauses sooner. The response then stops with `server_timeout`, and when `stop_details.resumption` has the type `available`, the backend sends the complete blocks and the token in the next request.

Any client timeout on the whole request should be set to the server timeout or higher, so that the client waits for the response.